**Tunnels API authentication options for a host**

The Tunnels API accepts two approaches from a host deploying an MCP tunnel on Claude Platform (research preview). Programmatic access, the recommended one, has the setup component authenticate through Workload Identity Federation. It depends on the host having an OIDC identity provider; a cloud VM metadata server and SPIFFE are two examples. Manual provisioning is the second approach and skips programmatic access. A host that has no OIDC identity provider follows the install flow without programmatic access.